**Runbook: a streamed Claude tool call cannot be executed**

Follow these steps when an application using fine-grained tool streaming (`eager_input_streaming` set to `true` on a tool in the Claude Messages API) ends a turn with tool input it cannot use.

**Step 1. Read the stop reason.** A value of `max_tokens` means the response ran out of room, possibly in the middle of a parameter. You have two options: send the request again with a higher `max_tokens`, or repair the partial input.

**Step 2. Check for an open strict tool call.** If the call belongs to a strict tool and its block stayed open, do not run the tool and do not report an `INVALID_JSON` error for it. Omit that call from the next request. A strict tool should run only when the stop reason is `tool_use`.

**Step 3. Consider unvalidated fragments.** Truncation is one cause of unusable input, and the other is the feature itself. The server streams fragments without checking them, so they can join into a string that is not valid JSON.

**Step 4. Tell Claude about the failure.** A tool cannot run on invalid or incomplete JSON. Outside the case in Step 2, return an error result:

```json
{
  "type": "tool_result",
  "tool_use_id": "toolu_01A09q90qw90lq917835lq9",
  "is_error": true,
  "content": "{\"INVALID_JSON\": \"<the unparseable input you received>\"}"
}
```

Before sending, confirm that `tool_use_id` identifies the failed call, that `is_error` is `true`, and that `content` is a string holding the serialized wrapper. Produce that string with a JSON library. Concatenating it by hand risks incorrect escaping of quotes and other special characters in the bad input.